Renaming an organization's API key through the Claude API takes one `POST` to `/v1/organizations/api_keys/{api_key_id}`, the beta Update API Key endpoint, with the key's ID in the path. The new label must be a string of 1 to 500 characters, so an empty string is too short and anything past 500 characters is too long. The label goes in the body field `name`:

```json
{"name": "Developer Key"}
```